Effort, set at the top-level `output_config.effort`, can differ between a refused request and the retry that redeems its fallback credit token (beta) on three platforms: the Claude API, Claude Platform on AWS and Microsoft Foundry. There the retry may change the value, add the field or remove it. Two situations cancel the allowance. One is a token that came from a message thread. The other is a retry that also has to leave out `thinking` or `output_config.task_budget`.